# How to set up the Corporate Counsel Plugin

These steps configure `corporate-legal`, the Corporate Counsel Plugin in Anthropic's claude-for-legal repository.

**1. Run the cold-start interview.** This is the plugin's first-run command:

```
/corporate-legal:cold-start-interview
```

It walks through module selection and then holds a short targeted interview for each active practice area. The answers become a modular practice profile with only the relevant sections, saved at `~/.claude/plugins/config/claude-for-legal/corporate-legal/CLAUDE.md`. The configuration at that path survives plugin updates.

**2. Use the flags when needed.** The same command accepts `--module [m&a | board | public | entities]`. Per-deal setup, which exists for the M&A module only, uses a different flag:

```
/corporate-legal:cold-start-interview --new-deal
```

**3. Configure integrations.** Several features refer to Slack, Google Drive, SharePoint, Box, Intralinks or Datasite. According to the prerequisites in the plugin's README, these integrations require MCP servers, the connectors to those services, which are configured in your environment and are not bundled with the plugin. Define them in `.mcp.json` at the repo or user level. Skills and agents detect at runtime what is available and adjust. If no servers are present, the plugin falls back to file output: drafts are written locally rather than posted to a channel, and tracker files are written to disk.

**4. Create matter workspaces if you serve several clients.** The `/corporate-legal:matter-workspace` command is for multi-client private practice only. Its operations are new, list, switch, close and none, and it isolates each client or matter so that context does not leak from one to another.